A ceramicist named Hana worries that any course with AI in its title is a sales pitch, and that she will count as a failed student if she finishes it and still works entirely by hand. Her studio partner Tobias has the reverse worry: he already uses AI and expects a lecture.

Both of them can take the Claude Academy course "AI Fluency for Creative Work" without a verdict being fixed in advance. The course treats "no AI" and "AI integration" as equally legitimate outcomes. Its condition concerns how a creator gets there: the outcome should be the result of analysis, not a default. Hana may finish with no AI in her practice and Tobias may finish with AI integrated into his, provided that each reached the position by working through the course's analytical tools.